**Which command to use in the Customer Support plugin for Claude**

The Customer Support plugin in the Claude marketplace offers five slash commands: `/triage`, `/research`, `/draft-response`, `/escalate` and `/kb-article`. The first two sort tickets and find answers. The other three each produce a piece of writing, and the choice among them depends on where the issue stands and what the writing is for.

| Situation | Command | What it produces |
|---|---|---|
| A customer needs a reply | `/draft-response` | A customer-facing reply |
| Engineering or product needs to look at the issue | `/escalate` | An escalation brief |
| The case is resolved | `/kb-article` | Self-service content |

**When the customer is waiting for an answer,** choose `/draft-response`. The drafts are professional in tone and are fitted to the situation and to the channel in use.

**If the issue needs engineering or product attention,** choose `/escalate`. An escalation passes an issue to another team, and the plugin packages it with three elements: full context, steps to reproduce the problem, and the business impact.

**Once a case has been resolved,** choose `/kb-article`. The plugin can turn a resolved issue into a knowledge base article, a piece of self-service content that customers can consult on their own. The stated purpose of these articles is to reduce future ticket volume.